**Pull request: code-focused summaries for the site-builder assistant**

*What changes.* Our Python service calls Claude Opus 5.6 with threshold compaction, the Messages API beta that summarizes older context at a token threshold. This change supplies our own summarization prompt through `instructions`:

```python
response = client.beta.messages.create(
    betas=["compact-2026-01-12"],
    model="claude-opus-5-6",
    max_tokens=16000,
    messages=messages,
    context_management={
        "edits": [
            {
                "type": "compact_20260112",
                "instructions": "Focus on preserving code snippets, variable names, and technical decisions.",
            }
        ]
    },
)
```

*Reviewers, please note.* That one sentence becomes the whole prompt. The API does not merge it with the default; the default disappears.

*Gaps to close before merge.*

1. Continuity wording. Default prompts vary by model, and one of them calls the conversation a partial transcript of the initial task, warns that the raw history may be inaccessible and will be replaced by the summary, and requests anything helpful, including state, next steps and learnings, in a `<summary></summary>` block. Our sentence asks for none of this.
2. Protected values. On Claude Opus 5.6 and Claude Sonnet 5.6, the default tells Claude to omit values that the system prompt or system messages say not to reveal, to retain the rule guarding each value, and that it may include what the user shared. Our prompt should state all three. A summary can contain confidential values regardless, so end users should not see it.

*Known cost.* With custom `instructions`, Claude Opus 5.6 summarizes from the visible conversation alone, and details present only in earlier thinking blocks are dropped. The same holds for Claude Opus 5.5, Sonnet 5.6 and 5.5, Fable 5.2 and 5.1, Mythos 5.2 and 5.1, and Haiku 5.5. If the assistant depends on such details, close this request and keep the default prompt.